**Batching Requests (plugin-dev, mcp-integration)**

"Batching Requests" is a performance optimization in the tool-usage guide of the mcp-integration skill, part of Anthropic's plugin-dev toolkit for Claude Code. The guide labels a single Model Context Protocol (MCP) search call with filters as good, after which the command processes everything returned. It labels many individual queries, one per item ID, as something to avoid. The recommended form is:

```markdown
Steps:
1. Call mcp__plugin_api_server__search with filters:
   - project_id: "123"
   - status: "active"
   - limit: 100
2. Process all results
```